A pediatrician preparing a talk for parents wants figures on how many young children receive their vaccines, and she expects someone in the audience to ask whose figures they are. The PopHIVE Public Health Data plugin, available in the Claude marketplace, includes childhood immunization data, and its listing names two origins for it: CDC NIS and Epic Cosmos. The plugin gives access to PopHIVE's public health datasets, which the listing attributes to Yale School of Public Health, and immunizations are one of the areas it covers. After adding the plugin through the "Add to Claude" link on its marketplace page, she has childhood vaccination data whose two named contributors, CDC NIS and Epic Cosmos, she can list on her slides.